"But I'm logged in, and the token prints fine," an intern writes in the team chat. Her used-car description writer keeps getting refused with status 403, and signing in to Google again has changed nothing.

Being recognized and being allowed are separate checks on Claude Models on Google Cloud (Anthropic managed). Google Cloud's gateway at `claude.googleapis.com` first examines the caller's Google Cloud credentials. It then asks whether that caller holds the IAM permission, Google Cloud's unit of access, that the particular request needs. When the permission is missing, Google Cloud answers with an HTTP 403 error. This check comes before the step that forwards the request to Anthropic.

A fresh token for the same identity doesn't add a permission. Permissions are granted through IAM roles, so the identity behind her token needs a role containing the permission that her request requires.